**Who is responsible for attaching MCP Resources?**

*I've built integrations before and expected the model to be in charge of pulling Resources into context. Is that how the spec frames it?*

No. Version 2026-07-28 of the Model Context Protocol (MCP) specification places Resources under application control. It describes them as contextual data that the client attaches and manages, with file contents and git history as examples. A Resource is structured data or content from an MCP server that gives the model additional context, but the control hierarchy assigns it to the application. The model-controlled primitive is Tools, which are executable functions that let models perform actions or retrieve information. Prompts, the remaining primitive, are user-controlled templates.